For rollbacks of self-hosted Claude Managed Agents, idle cleanup (the deletion of an idle session's `/workspace` files after a set time) has one rule: it is switched off every time. That holds even when the plan is only to redeploy the old release, since a redeploy can turn into a restore of the database backup, and cleanup after a restore can delete needed files. The setting is changed in the old release's files and in the new release's files, so cleanup remains disabled no matter which of the two is started.